**We run two Enterprise Frontier Safeguards stacks in one AWS account. Can the roles from stack A reach stack B's bucket?**

No. Each Enterprise Frontier Safeguards (EFS) customer-held bucket policy denies `s3:*` to IAM roles named `anthropic-efs-*`, with one exception: roles in the same AWS account, with no path, whose names match `anthropic-efs-${RoleDigest}-*`. RoleDigest is the 20-character value that belongs to one organization id, user profile ID and bucket name, so stack A's role names don't fit stack B's pattern.

Two statements do the work. `OnlyThisStacksAnthropicRoles` shuts out roles from other stacks and other accounts. `NoAnthropicRoleUnderAPath` shuts out any role whose ARN matches `role/*/anthropic-efs-*`. If one of your own roles needs the bucket, keep `anthropic-efs-` out of its name and its path.